Batch jobs and uploaded files get different audit treatment on Claude Platform than ordinary Claude API calls. Zero data retention (ZDR) leaves out the Message Batches API and the Files API, and the record of human access by Anthropic staff leaves them out too. Prompts, completions and data embedded directly in Claude API inputs at `api.anthropic.com` do produce `anthropic_access` events on a human view. The feature that draws this line and writes those events is Access Transparency.